**Questions and answers about Subbly's Claude marketplace plugin**

*What kind of product is Subbly?*
Subbly is an ecommerce platform available as a plugin in the Claude marketplace. The listing describes it as all-in-one, and says users can rely on AI through it to launch, run and grow a business on any ecommerce or subscription ecommerce model.

*Is it meant for new businesses or established ones?*
Both, by Subbly's account. The listing names first-time entrepreneurs and established brands that are scaling as its users. It also says the platform provides all that is needed to get an ecommerce website started using AI and to grow the business.

*Can a newcomer try it first?*
A free trial is available, and the listing offers it to new users.

*Does the plugin cover products that are not subscriptions?*
Its tool names refer to both kinds. Among the plugin's tools, which are its named operations, `archive_one_time_product` refers to one-time products and `archive_subscription_product` refers to subscription products. That pairing matches the listing's mention of ordinary ecommerce as well as subscription ecommerce.

*What else do the archive tools cover?*
Eight more object types have one. Bundles and bundle plans have `archive_bundle` and `archive_bundle_plan`, while plans have `archive_plan`. Collections and coupons are covered by `archive_collection` and `archive_coupon`. The set is completed by `archive_inventory_item` for inventory items, `archive_order` for orders and `archive_variant` for variants.